**Got access to `claude-mythos-preview`. Can I count on web search wherever I deploy it?**

Count on three platforms. For Claude Mythos Preview, the web search tool, which lets Claude pull real-time web content and cite it, is supported on:

- the Claude API
- Claude Models on Google Cloud (Google managed)
- Microsoft Foundry

That list is shorter than the one for web search overall, which also includes Claude Platform on AWS and Claude Models on Google Cloud (Anthropic managed). Don't carry the general list over to this model. Keep the platform's own limit in mind too: the Google managed offering has only the basic `web_search_20250305` tool, without dynamic filtering (code-based trimming of results).